**Q: Are MCP Server Cards locked to the AI Catalog's development? And where is the canonical discovery path defined?**

They are not locked together. According to SEP-2127, the Model Context Protocol proposal created on 2026-01-21, Server Cards (metadata documents describing MCP servers before connection) can be developed and iterated on independently of the AI Catalog, the protocol-agnostic mechanism for identifying AI artifacts. One condition applies: catalog entries must be able to identify Server Cards that are hosted and maintained elsewhere.

The canonical discovery path, along with the relationship to the AI Catalog, is specified in the discovery document in the `docs` folder of the `modelcontextprotocol/experimental-ext-server-card` GitHub repository, not in the proposal's own text.